**Where to list the groups that need Claude Enterprise seats**

Each group whose members need seats under the Claude Enterprise consumption model, which replaces Standard and Premium seats, should be accounted for in the org's SCIM provisioning settings. An admin gets there by opening Organization settings, choosing Organization and access, then User provisioning, then SCIM directory sync. The place on that page where all such groups should appear is the Enable group mapping table.